**Q: I've seen vector stores that keep only a reference key per vector. Does RAG require putting the full chunk text in the store?**

It doesn't. Some RAG (retrieval-augmented generation) implementations store only an ID with each embedding, and that ID points back to the original text. What matters is that you can get the readable text for any embedding that a search returns, since the embedding itself is only an array of numbers.

The example in Claude Academy's "Claude with Google Cloud's Vertex AI" course takes the other route for simplicity. Its Python code stores the content directly with each vector in a custom `VectorIndex` class:

```python
store = VectorIndex()

for embedding, chunk in zip(embeddings, chunks):
    store.add_vector(embedding, {"content": chunk})
```

A search result then exposes the text as `doc["content"]`.